**`hasMore` in an MCP `events/poll` response**

`hasMore` says whether more events are available beyond the batch just returned by `events/poll`, the polling method of the MCP Events extension (SEP-3415, Final, created 2026-10-05). When it is `true`, the client SHOULD poll again immediately with the updated cursor to drain the backlog, ignoring `nextPollMs`, the server's recommended delay in milliseconds. When it is `false`, the client waits `nextPollMs` before its next poll.